**Prefetch vs. bigger tool-result pages for a Claude agent: which saved more, and did tail latency improve?**

Prefetch saved more in the Claude Cookbook's latency eval (November 2026), run on Opus 5.5 at medium effort. Prefetch, where code makes the known first tool calls and includes the results in the first user turn, reduced calls per task from 3.5 to 2.4 and cut p50 (median) latency by 13%, from 6.2 to 5.3 seconds. Bigger pages, which doubled the rows each lookup returned, took calls from 3.5 to 3.3 and cut p50 by 10%, to 5.5 seconds. The tail did not move much: neither lever significantly changed p90 latency or accuracy. Latency depends on service conditions, so these results may not replicate.